The expression `client.messages().batches()` opens the message batches namespace on an `AnthropicClient`, the client type of the Anthropic Java SDK. The SDK's support for batch processing with the Claude API is grouped there, one level below `messages()`. Batches can be listed, and the listing can be paginated through.

```java
AnthropicClient client = AnthropicOkHttpClient.fromEnv();

// Namespace for batch processing
client.messages().batches();
```